For users on a Team or Enterprise plan to select **Let Claude try** on a CAPTCHA, someone signed in as Owner or Primary Owner has to enable it under **Organization settings > Capabilities**, checking the selected roles and clicking **Turn on** if a role list opens. An Enterprise user who holds a custom role needs a matching capability as well. Both the setting and that capability are named **CAPTCHAs and other human checks**, and the setting isn't available where HIPAA is enabled.